Web search triggering in the Claude API is steerable through the system prompt. Instructions there can encourage a supported model such as Claude Opus 5.6 to search more readily or to prefer answering directly. An enforced limit is a separate setting: `max_uses` on the web search tool caps the number of searches in a turn. In a Python Messages API call, a cap of five looks like this:

```python
tools=[{"type": "web_search_20250305", "name": "web_search", "max_uses": 5}]
```